Once a TypeScript application is connected to a Model Context Protocol (MCP) server, that server's tools can be offered to Claude in two moves. The application asks the MCP client for them with `listTools()`. It then starts the Anthropic TypeScript SDK's beta tool runner, `anthropic.beta.messages.toolRunner()`, with a converted version of the list. The conversion needs both the tools and the client, and it's performed by `mcpTools(tools, mcpClient)`. In the code, `anthropic` is the SDK client.

```typescript
import { mcpTools } from "@anthropic-ai/sdk/helpers/beta/mcp";

const { tools } = await mcpClient.listTools();
const answer = await anthropic.beta.messages.toolRunner({
  model: "claude-opus-5-6",
  max_tokens: 1024,
  messages: [{ role: "user", content: "Check the build status" }],
  tools: mcpTools(tools, mcpClient)
});
```